**Safety classifier flags on Claude consumer conversations**

Anthropic's safety classifiers can flag conversations from Claude consumer accounts, which are Claude Free, Pro and Max, including Claude Code used with those accounts. A flagged conversation may still be used for four purposes: improving Anthropic's internal trust and safety models, detecting harmful content, enforcing Anthropic's policies, or advancing its safety research. Anthropic states this as a caveat to its privacy protections for consumer users.